Ingrid, a site reliability engineer, sees an unfamiliar message under the spinner while Claude Code is responding:

```text
Working with Terraform? Install the terraform-helpers plugin:
/plugin install terraform-helpers@your-marketplace
```

This is a plugin suggestion. Her organization's marketplace defines `relevance` signals for that plugin, patterns such as commands Claude has run or files it has read, and one matched her session. Nothing was installed. If she wants the plugin, she runs the `/plugin install` command shown.

A colleague who started Claude Code in a matching folder saw a shorter form before sending any message:

```text
plugin suggestion: terraform-helpers@your-marketplace · /plugin
```

That one-line notification appears when a `cwd` signal, a working-directory pattern, matches at session start. Setting `spinnerTipsEnabled` to `false`, for the user or the project, turns off both messages.